`workspace_role` is the response field that tells which role a user holds in a Workspace. It comes back from the Claude API's Get Workspace Member endpoint, which sits among the beta organization endpoints and is called with `GET /v1/organizations/workspaces/{workspace_id}/members/{user_id}`. The example response gives the field this value:

```json
"workspace_role": "workspace_admin"
```